**Q: I saw "preference" scopes for Zoom Contact Center and the name seems vague. What do they actually let an app touch?**

Every API associated with them concerns system statuses. In the classic OAuth scopes reference of the Zoom plugin for Claude, `contact_center_preference:read:admin` ("View your contact center preference information") covers List system statuses and Get a system status.

Its counterpart, `contact_center_preference:write:admin` ("Manage your contact center preference information"), covers Create a system status, Update a system status and Delete a system status. An app looking for the system status APIs finds them under the preference name.